Start from the problem when picking a way to control context on the Claude API. If the issue is general length, with conversations routinely running up against the context window limit, reach for server-side compaction, which automatically summarizes what came earlier (beta; Claude 4.6 and later, plus Claude Mythos Preview). If the need is narrower, such as dropping old tool results from an agent's history or handling earlier thinking blocks, the feature with those extra strategies is context editing.